**I'm confused about model timeouts in self-hosted Claude Managed Agents. Does every retry get a fresh 20 minutes? And what handles a response that just hangs?**

Retries don't get a fresh clock. Two settings cover these cases.

`limits.model_call_timeout` (`CMA_LIMITS__MODEL_CALL_TIMEOUT`) defaults to `20m` and bounds one whole model call, with its retries counted inside that time. When the time is up, the server cancels the call.

`limits.stream_idle_timeout` (`CMA_LIMITS__STREAM_IDLE_TIMEOUT`) defaults to `5m` and handles the hang. If a model call's response delivers nothing for that long, the server abandons that attempt. The first setting measures total running time for the call, while the second measures silence within a single attempt.